**`dontAsk`, `--safe-mode`, `--bare`, `disableAllHooks`: when mods can't load**

A session in `dontAsk` mode has nobody to approve a mod, so an event-handling plugin that Claude writes there doesn't load. The same goes for the `claude -p` run that writes the mod, in a mode that asks first. Starting Claude Code with `--safe-mode` or `--bare`, setting `disableAllHooks`, or an organization's managed settings blocking mods disables them. An interactive session in an untrusted workspace also blocks loading. In all these cases Claude Code (v2.1.287 or later) doesn't ask to load the mod.